While wiring up a worker that lets an agent run test suites on a game studio's build machines, a developer sets the key on the API client and wonders whether the worker object needs it too.

It does. In Claude Managed Agents (beta) self-hosted sandboxes, the environment key (`ANTHROPIC_ENVIRONMENT_KEY`, which covers one environment's work queue) goes in two places. `EnvironmentWorker` is the SDK helper that polls for work and executes tools, and it receives the key alongside the client.

| SDK | On the client | On `EnvironmentWorker` |
|---|---|---|
| Python | `auth_token=` | `environment_key=` |
| TypeScript | `authToken` | `environmentKey` |

The client half in Python:

```python
import os
from anthropic import AsyncAnthropic

environment_key = os.environ["ANTHROPIC_ENVIRONMENT_KEY"]
client = AsyncAnthropic(auth_token=environment_key)
```

Pass that same variable as `environment_key=` when constructing `EnvironmentWorker`, imported from `anthropic.lib.environments`.